Extended thinking, Claude Platform's deprecated `"enabled"` thinking type, places a requirement on turn structure: the final assistant turn of the request has to start with a thinking block. When that turn starts with something else, the API serves the request with thinking off. The rules for thinking with tool use apply to extended thinking requests as well.